**I'm checking a Claude Enterprise MCP tunnel image with cosign and it says `no signatures found`. What should I look at?**

Three things can be checked on your side:

- Your cosign must be version 3 or later.
- The address you verify must be the public one on `us-docker.pkg.dev`.
- The digest must match the one in the published list of MCP tunnel releases.

Correct whichever is off and run the verification again. If `no signatures found` still comes back after those checks, contact your Anthropic account team. The account team is also the contact for any other cosign error apart from `tuf refresh failed`, which has its own fix. Leave the chart or image uninstalled and don't run it while verification fails.